**Why the server drops a sandbox in the middle of a session**

A Claude Managed Agents self-hosted sandbox on a Kubernetes cluster can be dropped by the server even though its session has not finished. Long-running sessions can meet this limit, because the credential a sandbox holds for its session does not stay valid indefinitely. Once that credential runs out with the session still going, the server lets the sandbox go, and new work is queued on the following message. The credential in question is the session token.